**Counting unpushed commits across different checkout styles**

Lena maintains session hosts where some repositories are cloned normally, some are fetched into an empty repository, and a few end up on no branch at all. She needs one test for whether Claude committed something it hasn't pushed.

The reference Stop hook for Claude Code self-hosted runners (public beta, Team and Enterprise plans), which runs when Claude finishes responding, counts commits on HEAD that aren't reachable from `FETCH_HEAD` or an `origin` remote-tracking ref:

```sh
d="$CLAUDE_PROJECT_DIR"
base=""
git -C "$d" rev-parse --verify -q FETCH_HEAD >/dev/null && base="FETCH_HEAD"
if [ -z "$base" ] && [ -z "$(git -C "$d" for-each-ref --count=1 refs/remotes/origin 2>/dev/null)" ]; then
  exit 0
fi
unpushed=$(git -C "$d" rev-list HEAD --not $base --remotes=origin --count 2>/dev/null) || unpushed=0
```

This works the same for init+fetch checkouts, clone-based checkouts and a detached HEAD. When neither `FETCH_HEAD` nor any `origin` ref exists, there is no reference point, so the script stays silent rather than raising a false positive on a read-only turn.